**Scripts stop advancing while output piles up**

When plenty of output sits unread by the agent, the server may hold scripts in a pause. Volume matters in a second way too: what a script outputs at its start and what it outputs much later add up against the same limit, and its calls' results are likewise counted from start to finish. Both behaviors apply to scripts under async tools, a beta feature of Claude Managed Agents.